**"Local" versus "remote" sessions: is that relative to my server?**

*I keep seeing both terms around Claude Compliance API errors. I figured local means the machine that makes the API call.*

The words describe where the session itself runs, not where your client sits. In Compliance API terminology, a local session runs on a user's machine, and a remote session runs in the cloud.

The distinction helps when you read errors, because some of them are described for local sessions specifically. The local session messages endpoint can return a 400 with the error code `transcript_page_read_limit_exceeded` when a page of a very large session's transcript is too large to read. Local sessions being temporarily unavailable is also one of the exceptions to the usual backoff rule for 502, 503, 504 and 529 responses.